`type` and `cursor_position` are two actions in the Claude Messages API computer toolset. The `type` action takes a `ComputerTypeInput` and types the string in its `text` field on the keyboard. The `cursor_position` action takes a `ComputerCursorPositionInput` and gets the current (x, y) pixel coordinate of the cursor. A `type` input looks like this:

```json
{
  "text": "Hello, world"
}
```